**`cma-egress` is found through the environment**

`cma-egress` is the egress gateway of self-hosted Claude Managed Agents, a proxy between sandboxes and the internet that is off by default. Once it is on, it is a sandbox's only route out, and sandboxes locate it through `HTTPS_PROXY` and related variables. A program therefore gets internet access only when it reads those variables. Java tools such as Maven and Gradle don't read them, and they can't reach any host.